**True or false: five claims about Claude requests in PHP**

Each statement concerns `$client->messages->create(...)` in the Anthropic PHP SDK.

**1. "Adaptive thinking needs a token number from the developer."** False. With `thinking: ['type' => 'adaptive']`, Claude decides dynamically when to think and how much. It is the mode to use on Fable / Mythos 5/5.1/5.2, Opus 4.6+ and Sonnet 4.6+.

**2. "On an older model, a budget of 800 tokens is fine."** False. Older models take `['type' => 'enabled', 'budgetTokens' => N]`, where N has a minimum of 1024 and must stay below `maxTokens`. A budget equal to `maxTokens` also breaks the rule.

**3. "A thinking budget is treated alike on Sonnet 4.6 and Sonnet 5."** False. On Sonnet 4.6 and Opus 4.6 the budget form is deprecated. On Sonnet 5+, Opus 4.7+ and Fable / Mythos 5/5.1/5.2 it is removed, and sending it yields a 400.

**4. "Claude Opus 5 can run with thinking turned off."** True, under a condition. Opus 5 accepts `['type' => 'disabled']` when effort is `high` or lower and returns a 400 when effort is `xhigh` or `max`. The claim does not carry over to Opus 5.5, Opus 5.6 or Sonnet 5.6, which return a 400 for disabled thinking whatever the effort.

**5. "Prompt caching always requires choosing a block by hand."** False. Setting `cacheControl` on a particular block, such as the last system text block, is one option. The other is the top-level `cacheControl:` argument, which puts the marker on the last cacheable block automatically.